**I always default-deny egress and allowlist from there. Is that the recommended setup for the Claude Code self-hosted Agent Proxy pod too?**

The recommended setup runs the other way: leave the pod's outbound access open, and block the address ranges that sessions don't need. In a Kubernetes NetworkPolicy, that means allowing `0.0.0.0/0` and `::/0` and listing the blocked ranges under `except`.

If you do need an allowlist, include the outbound paths documented for the proxy, without `claude.ai` and `downloads.claude.ai`. One exception matters in either design. When the pod has its own cloud identity, the endpoint that serves its credentials must stay reachable, so don't block the cloud metadata address if the pod's identity uses it.